**Pending Managed Agents calls that need no answer after a reconnect**

Not every tool call listed as waiting deserves a reply when a client rejoins a paused session in Claude Managed Agents, a beta feature. Two conditions each rule a call out. One is that the session thread holding the call has terminated. The other is that the thread already contains a result for the call that didn't come from you, visible as a `user.custom_tool_result` or an `agent.tool_result` event.